**Claude Code's `--bg` and `--print` flags**

`--bg` and `--print` (short form `-p`) are Claude Code command-line flags that cannot be used in the same command. Passing both, as below, produces the error `--bg and --print conflict`.

```bash
claude --bg --print
```

`--bg` has a second error. When Claude Code cannot work out whether `--bg` on the command line is meant as a flag or as ordinary text, it starts nothing and prints `Couldn't tell whether --bg is a flag or text here, so nothing was started`.